An engineering manager watched one line on his chart sit flat at zero, the one meant to show Claude making several changes to a file in a single step. His developers insisted Claude was editing files for them constantly.

Both observations are right. The chart plots `chat_cowork_unified_metrics.sessions.multi_edit_tool_count` from List User Activity (`GET /v1/organizations/analytics/users`), available on a Claude Enterprise plan with an API key holding the `read:analytics` scope. The `sessions` object reports Cowork activity recorded while members had Chat and Cowork unified, Cowork's features inside claude.ai chat, turned on. Claude no longer has a multi-edit tool, so this field should read 0 whenever it is not null. Every edit now happens as its own Edit tool call and is counted in `edit_tool_count` and `file_edit_count`. He should chart those two fields of `sessions` to see the editing work.